**I connected Microsoft 365 to Claude. How do I use it in a chat? Do I have to pick a tool?**

You don't pick tools yourself. Open a conversation in Claude and select **+** at the lower left of the message box. Find **Microsoft 365** under **Connectors** or **Plugins**, and turn it on. After that, type a question that needs your Microsoft 365 data, such as "Summarize email conversations about the product launch," or ask for an action, such as sending an email or updating a file. Claude detects which of the Microsoft 365 connector's tools the request needs and uses them. Requests that change something require write actions, which administrators control on work or school accounts.